**We've got a customer who is really fed up, and things have already been escalated. I was going to have Claude draft the reply with the support plugin. What changes when someone's upset?**

The `/draft-response` skill in Anthropic's customer-support plugin treats a frustrated or escalated customer as a relationship stage of its own, alongside new and established customers. It makes four adjustments. The reply carries extra empathy and acknowledgment. Response times are treated with urgency. The customer is given a concrete action plan with specific commitments. Finally, feedback loops are kept shorter. Two of these adjustments shape what the message says, and the other two, urgency and shorter loops, concern timing.